**Q: I'm new to MCP but know HTTP caching well. Is there anything like `Cache-Control` here?**

There's a close parallel. Cacheable results in the Model Context Protocol (MCP) specification, version 2026-07-28, carry two fields that give caching hints to clients.

The first, `ttlMs`, is the time-to-live: an integer number of milliseconds for which the client MAY consider the result fresh. Its semantics are analogous to HTTP `Cache-Control: max-age`.

The second, `cacheScope`, controls who may cache the response and is either `"public"` or `"private"`, analogous to `Cache-Control: public` versus `Cache-Control: private`. One field answers "for how long," and the other answers "shared with whom." Together they appear on complete results of operations such as `tools/list` and `resources/read`.